**New to mods here. How does Claude Code work out which calls count as read-only when it sets `e.isReadOnly`?**

Each tool reports it, and the rule depends on the tool. In a Claude Code mod's `tool.check` hook, which handles the decision on whether a tool call may run, the field works like this:

- **Tools such as Read, Grep, Glob, and WebSearch** report every call as read-only.
- **Bash** reports a call as read-only when the command passes Claude Code's built-in read-only command check.
- **An MCP tool** reports a call as read-only when its server sets the tool's `readOnlyHint` annotation to `true`.

When a call isn't reported as read-only, `e.isReadOnly` is absent, not `false`. The field needs Claude Code v2.1.304 or later, and since it is the tool's own report, it shouldn't be your only reason to approve a call.